Some settings of a connected OAuth 2.0 server can't be read back from the Claude Tag console: only your own records hold the **Resource**, **Scope** and **Allowed API paths**. The rest is on screen. Where the connection applies is in the connector's **Access from** table, and the **Methods** and **Path prefixes** limits are in **Edit connection**. The token endpoint, bundle, allowed hosts and any audience are in the **Authorization servers** table. Gathering all of this is the first step before removing an authorization server that you plan to connect again.